# The tools of the Verisk XactRestore plugin, compared by group

The Verisk XactRestore plugin in the Claude marketplace links Claude to Verisk's XactRestore for building estimates. It provides 18 tools, the named operations available to Claude through the plugin. Their names fall into five groups: jobs, projects, estimate rooms or areas, construction line items, and company information.

| Group | Count | Tools |
|---|---|---|
| Jobs | 3 | SearchRemodRestorationRoofingJobs, GetRemodRestorationRoofingJobDetails, GetRemodRestorationRoofingOptionDetails |
| Projects | 2 | SearchRemodRestorationProjects, CreateRemodRestorationProject |
| Estimate rooms or areas | 5 | SearchEstimateGroupsRoomsAreas, CreateEstimateRoomOrArea, UpdateEstimateRoomOrArea, DuplicateEstimateRoomOrArea, ArchiveEstimateRoomsOrAreas |
| Construction line items | 7 | SearchConstructionLineItemsCatalog, GetConstructionLineItemPricing, SearchConstructionLineItemsInGroup, AddConstructionLineItemsToEstimate, UpdateConstructionEstimateLineItems, ArchiveConstructionEstimateLineItems, GetConstructionLineItemAvailableActivities |
| Company | 1 | GetCompany |

The verbs that open the tool names differ from group to group. Job tools begin only with Search or Get, while the project pair has one Search tool and one Create tool. Rooms and areas use five different verbs across their five tools: Search, Create, Update, Duplicate and Archive. DuplicateEstimateRoomOrArea is the only Duplicate tool among the 18.

Construction line items, the individual entries of an estimate, form the largest group. It holds two Search tools, one named for the catalog and one for items in a group, along with two Get tools, for pricing and for available activities. Its remaining three tools begin with Add, Update and Archive. Archive tools appear in two groups only, rooms or areas and line items. GetCompany stands alone as the plugin's tool for company information.